`/lovable:build` is the command in the Lovable plugin for Claude Code that creates a new Lovable project. It takes a description of the desired app, creates the project from that description and monitors the build. Deployment to a public URL is an optional last step, and the plugin asks for confirmation before publishing there. The plugin's marketplace listing offers this example request: "build me a project tracker with a Kanban board".